The closing-checklist skill in Anthropic's corporate-legal plugin (claude-for-legal repository) accepts one optional argument, an item ID plus a status update. Its argument hint reads:

```yaml
argument-hint: "[optional: item ID + status update]"
```

That argument decides which mode runs. When a status update is supplied, the skill runs Mode 3 and updates the matching checklist item. When none is supplied, it runs Mode 4, which reports the items blocking the deal's close, the critical path and the days to close.